Devon runs a product team and has reminded everyone three times to mention when AI helped with a document. Nobody wants to go first, since it feels like confessing to a shortcut.

The note he wants is called an AI diligence statement: it says what AI did, what the person did, and who is accountable. Adoption starts with leaders, because they set the tone. When a manager attaches a statement to their own deliverables, the team reads disclosure as a professional norm instead of an admission of weakness. Devon can add one to his next strategy document, then walk the team through how Claude helped draft it and what he changed while reviewing. That gives colleagues a concrete model to copy. Transparency is contagious, but it needs a visible starting point, and Devon's own work can be that point.